Claude Opus 5.5 at `low` effort shows why a stronger model at lower effort belongs among the candidates you price on your own traffic. On Anthropic's SWE-bench Pro subset, whose scores are not comparable to the public leaderboard, it solved 87.4% of tasks for $0.12 USD per solved task. Claude Sonnet 5.5 at its default `high` solved 87.6% for $0.11 USD. The solve rates match within run-to-run noise, and Opus 5.5 cost about 7% more per solved task, although each of its token prices, cache reads included, is twice Sonnet 5.5's.